"Tool use with the Messages API" and "Introduction to evals" are the two short courses in Claude Academy's "Build with the API" group. "Tool use with the Messages API" has 9 lessons and a listed duration of 1.5 hr. "Introduction to evals" has 4 lessons and a listed duration of 1 hr. Both include 1 quiz and offer a completion badge.